**In the Claude API's beta organization Analytics reference, I keep seeing `BetaAnalyticsActor`. Is it one object with a fixed shape?**

No, it is a union. In the beta organization Analytics API, a `BetaAnalyticsActor` value is any one of four types, which the reference writes this way:

```
BetaAnalyticsActor = BetaAnalyticsReportUserActor or BetaAnalyticsServiceAccountActor or BetaAnalyticsFederatedActor or BetaAnalyticsAPIActor
```

Code that handles analytics actors therefore has four cases to cover: the report user actor, the service account actor, the federated actor and the API actor. A parser written only for `BetaAnalyticsReportUserActor` would cover one of the four members and miss `BetaAnalyticsServiceAccountActor`, `BetaAnalyticsFederatedActor` and `BetaAnalyticsAPIActor`.